A summer camp registrar is looking at a long list of words and positions extracted from an enrollment PDF that has no typeable boxes. "Last" and "Name" appear as separate items, and she cannot see how the list shows where an answer belongs.

The list is form_structure.json, written by `extract_form_structure.py` in the pdf skill of Anthropic's anthropics/skills repository. Under "Approach A: Structure-Based Coordinates", used when that script found text labels, Claude is told to read the file and identify four things. Label groups are adjacent text elements that form a single label, such as "Last" + "Name". Row structure comes from `top` values, since labels with similar ones are in the same row. Field columns mark the entry areas, which start after a label ends:

```
x0 = label.x1 + gap
```

Checkboxes need no calculation, because their coordinates are used directly from the structure.